**I send the same very long system prompt to Claude on every request from my Ruby app. How do I mark it for caching?**

Use prompt caching. In the Anthropic Ruby SDK, the system prompt goes in `system_:` as an array of text blocks, and you add a `cache_control` marker to the last block in that array:

```ruby
message = client.messages.create(
  model: :"claude-opus-5-6",
  max_tokens: 16000,
  system_: [
    { type: "text", text: long_system_prompt, cache_control: { type: "ephemeral" } }
  ],
  messages: [{ role: "user", content: "Summarize the key points" }]
)
```

This example has one block, so that block is also the last. If you split the prompt across several blocks, `cache_control: { type: "ephemeral" }` belongs on the final one. The call uses the regular `client.messages.create` method.